The contextual retrieval prompt in Claude Academy's "Claude with Amazon Bedrock" course asks Claude for a snippet that places one chunk of a document within the whole, for use in a RAG (retrieval-augmented generation) pipeline. The placeholder `{source_text}` holds the document and `{text_chunk}` holds the chunk, each inside its own pair of tags.

```
Write a short and succinct snippet of text to situate this chunk within the 
overall source document for the purposes of improving search retrieval of the chunk.

Here is the original source document:
<document>
{source_text}
</document>

Here is the chunk we want to situate within the whole document:
<chunk>
{text_chunk}
</chunk>

Answer only with the succinct context and nothing else.
```